Writing onboarding notes for a tax-season appointment scheduler, a developer gets stuck on one sentence: what will a newcomer see after pressing Enter? Some commands dumped text and others opened a full navigable view.

In the `ant` CLI, the command-line tool for the Claude API, the default output follows the kind of command. Commands that create or modify a resource use `auto`, which prints indented JSON. List and retrieve commands look at where output goes: on a terminal they open the interactive explorer, a fold-and-search text interface, and when piped they print indented JSON.

To make the notes match on every screen, the developer can pass `--format`, which overrides either default:

```bash
ant models list --format json
```

That command prints indented JSON even on a terminal, where `ant models list` alone would have opened the explorer.